Before asking an AI model to draft twenty quiz questions, a high school chemistry teacher named Owen wants to know whether the job is one that it can handle well. He has a two-page reading, a new conversation open, and a note about his students' level.

The Working Memory lesson in Claude Academy's AI Capabilities and Limitations course gives him three checks. Working memory means the context window, the fixed-size workspace that the model can attend to. It is in its capability zone when the material fits comfortably in the window, the session is current, and the user is supplying relevant context. Owen's reading is short, he is working within one live session, and his note about the class is relevant context. He pastes in the reading and the note, then asks for the questions in that same conversation.